Before booking time with the contracts team, a developer at a hotel group wants to know what needs signing. The group's Anthropic account team has confirmed that it is eligible to use Claude Opus 5.6 under legacy zero data retention (Legacy ZDR). Today the model serves an employee-only housekeeping planner, and a promptable offering is on next quarter's plan.

For the planner, nothing more needs signing. Once the Anthropic account team confirms eligibility, an organization's own internal use and its non-promptable offerings require no additional terms with Anthropic.

The promptable offering is different: the group must accept the Platform Zero Data Retention terms first, unless terms it already signed cover Claude Opus 5.6. The same split between internal or non-promptable use and promptable offerings holds for organizations that use Claude through a cloud provider and have eligibility confirmed by their Anthropic account team.